OpusClip, the AI video clipping company, connects Claude Code to its business tools through MCP (Model Context Protocol) servers. Anthropic's case study names six tools linked this way: HubSpot, Mixpanel, Zoom, Linear, Clay, and n8n. The Zoom connection is a custom MCP server that the team built with Claude Code to pull call transcripts.